# Side by side: two prompt shapes under Claude prompt caching

Whether the last block of a Claude Messages API request is a good place to cache depends on the shape of the prompt. Automatic caching (a top-level `cache_control` field) always picks the last cacheable block as the breakpoint. Explicit caching puts `cache_control` on a block that you choose.

| | Append-only chat | Fixed context with a varying tail |
| --- | --- | --- |
| Layout | History grows and old blocks stay unchanged | Static system context in blocks 1–5, timestamp and user message in block 6 |
| Breakpoint on the last block | Hits while each turn adds fewer than 20 blocks | Writes on every request, never reads |
| Suitable placement | Final block | Explicit breakpoint on block 5 |

**The chat.** Each request looks back through as many as 20 positions for the previous write. A jump from an entry at block 15 to a sole breakpoint at block 35 covers blocks 35 through 16, so block 15 is missed by one position and nothing is read.

**The varying tail.** Marking block 6 puts the timestamp into the hash, which then differs on the next request. Stepping back over blocks 5, 4, 3, 2 and 1 turns up nothing, because no request wrote an entry there. Automatic caching repeats the mistake by selecting that same changing block. With `cache_control` on block 5, every later request reads the cached prefix.

One rule covers both columns: mark the last block whose prefix is the same in every request that should share the cache. Where timestamps, per-request context or the incoming message form a varying suffix, that block is the end of the static prefix.

Automatic caching is unavailable on Amazon Bedrock (`bedrock-runtime`), where a top-level `cache_control` returns a 400 error.